A comics archive wants Claude to outline a 450-page graphic novel in one request. With every page inlined as base64, the call fails well before the page count that the developer expected to be allowed.

The Claude API accepts up to 600 images per request, or 100 on models with a 200k-token context window. The request size limit can arrive first: 128 MB on the first-party Claude API, with other platforms setting their own. Uploading pages through the Files API and referencing each `file_id` keeps the payload small. In Python:

```python
client = anthropic.Anthropic()
with open("page-001.jpg", "rb") as f:
    file_upload = client.files.upload(file=("page-001.jpg", f, "image/jpeg"))

page = {"type": "image", "source": {"type": "file", "file_id": file_upload.id}}
```

Many large images can still fail below 600, so the pages should be reduced in dimensions or file size before upload. Amazon Bedrock and Claude Models on Google Cloud (Google managed) accept only base64 sources.